A hiking-trail directory has Claude rewrite thousands of trail descriptions through the Message Batches API, all sharing one editorial brief. The developer kept the default reuse setting from the site's live chat feature and sees less reuse than she hoped.

That setting is the default 5-minute lifetime of prompt caching, the feature that lets the API resume from an already processed prompt prefix. Batch requests commonly take between 5 minutes and 1 hour to complete, so the 1-hour cache is typically the better choice for improving cache hits. It costs more to write: 2x the base input token price, compared with 25 percent above base for a 5-minute write. Reads cost a fraction of the base input price that differs by model. Even with the 1-hour cache, hits in batches remain best-effort.